The Quality Checklist is the final part of the Python MCP Server Implementation Guide, a reference file in the mcp-builder skill of Anthropic's anthropics/skills repository. It is meant to be worked through before a Python MCP (Model Context Protocol) server implementation is finalized. The checklist has six groups: Strategic Design, Implementation Quality, Tool Configuration, Advanced Features, Code Quality and Testing. Advanced Features is marked "where applicable", so its items count only for servers that need them.